**I've been working through the auth troubleshooting steps in the Zoom plugin's Windows Meeting SDK guide: token, SDKAuth return value, callback. I think the only one left is a connectivity check before SDKAuth. Is that right?**

Yes, testing the network is the fourth and last troubleshooting step in that authentication guide, which belongs to the partner-built Zoom plugin in Anthropic's knowledge-work-plugins repository. The test goes before the call to `SDKAuth`, the function that submits the JWT (JSON Web Token). The guide suggests trying to access zoom.us or checking the internet connection. Its snippet is only a placeholder, so the actual connectivity check is left for the developer to write:

```cpp
// Before SDKAuth
std::cout << "Testing network..." << std::endl;
// Try to access zoom.us or check internet connection
```